Hana maintains a desktop app that shows the contents of a Model Context Protocol (MCP) server as an expandable folder tree. To draw just the top folder, her code fetches the list of everything and splits the URIs on slashes to rebuild the hierarchy.

Her workaround follows from the protocol: MCP's existing `resources/list` operation is flat. Hierarchy-aware listing is on the agenda of the MCP Filesystems Working Group, whose charter plans to investigate listing scoped to a URI. That investigation includes an operation that enumerates one level below a URI, analogous to `readdir`, as well as traversal of a whole subtree. It also covers how both would relate to the flat `resources/list`.

A one-level operation would match what Hana needs when a user expands a folder. The charter only commits to investigating it and gives it no method name, so her client continues to use `resources/list`.